**Where should a Python developer start with browser automation on the Claude API?**

*I'm about to write a big dispatch loop that reads each browser action from Claude and runs it. Is that the normal way to do this?*

Hold off on the loop. In Python and TypeScript, the recommended starting point for the browser use tool, which lets Claude drive a browser your application runs, is the SDK's browser toolset class. The class is in beta. The SDK's tool runner, the helper that executes tool calls for you and is also in beta, can drive it. Handling the calls by hand remains possible, but then ordering the calls, answering each one and reporting failures are all your job. The class is described at `https://platform.claude.com/docs/en/agents-and-tools/tool-use/browser-use-sdk.md`.